**Am I right that the reporting skill in PaidSync.ai's Google Ads and Meta Ads Skills plugin only produces weekly reports?**

No, weekly is only one option. The skill, ads-results-recap, writes a results recap for a week, a month or any period, according to PaidSync.ai's listing in the Claude marketplace. It works across exports from Google Ads, Microsoft, Meta, LinkedIn and GA4. The listing names three kinds of reader for the recap: the owner, a boss or a client. Example prompts given for ads-results-recap include "how did we do" and "weekly report".